# Environments and network access in Claude Tag

Claude Tag, which lets Claude work in Slack channels, runs each channel's sessions inside an environment. An environment is a sandboxed compute configuration, and it includes a network access setting of its own. This setting matters because domain entries, another way to open up the network, admit hosts one at a time. When a channel's work needs more of the web, the environment setting is the one that grants broader access.

## The starting level

A newly created environment begins at **Limited access**. That level permits a documented set of package registries and developer hosts. A channel can therefore reach `pypi.org` or `registry.npmjs.org` without anyone adding a domain entry.

## Wider levels

Two choices cover the usual needs for more reach. Selecting **Full** opens any domain, and the environment list labels such an environment **Full access**. When the work needs only certain sites, an admin lists those hosts in the environment's network access setting instead.

## What the setting governs

In an Anthropic-hosted environment, the network access setting determines which pages Claude can open with its built-in fetch tool. A team that wants Claude to open and read pages, rather than answer from search results, needs an environment that allows the hosts serving those pages.

## How changes spread

An environment change reaches new threads. Several channels can run on the same environment, and editing an existing one affects every channel that runs on it. Raising an environment to **Full access** for the sake of one research channel also raises it for any other channel that uses that environment.